# Sequence of a Default Run of the Productivity Plugin's `update` Skill

Running `/productivity:update` without arguments, in the productivity plugin from Anthropic's anthropics/knowledge-work-plugins repository, takes Claude through seven steps in order.

**Step 1, load current state.** Claude is told to read `TASKS.md` (the plugin's markdown task list) and the `memory/` directory. Where these are absent, it should suggest `/productivity:start` first.

**Step 2, sync tasks from external sources.** The user's open or in-progress tasks are fetched from a project tracker like Asana, Linear or Jira, provided an MCP is available, and from GitHub Issues with `gh issue list --assignee=@me`, provided the session is in a repo. With no sources available, the run jumps to step 3.

**Step 3, triage stale items.** Active tasks are reviewed and stale ones are presented to the user.

**Step 4, decode tasks for memory gaps.** For every task, Claude attempts to resolve the people, projects, acronyms, tools and links it mentions, and keeps track of which are fully decoded.

**Step 5, fill gaps.** Terms that could not be decoded are presented in a group as questions. The user's answers are saved to people/, projects/ or glossary.md, whichever fits.

**Step 6, capture enrichment.** Tasks often hold more context than memory does, so links move into project or people files, deadlines into project files, and relationships become cross-references between people. A status change such as "launch done" updates the project status and demotes the item from CLAUDE.md.

**Step 7, report.** The run closes with a summary like the skill's example:

```
Update complete:
- Tasks: +3 from project tracker (e.g. Asana), 1 completed, 2 triaged
- Memory: 2 gaps filled, 1 project enriched
- All tasks decoded ✓
```